One page out of hundreds comes back with status 503 while a grant-tracking tool at a research institute walks through claude.ai chats. The developer's first instinct is to skip that page and move on, which would silently drop every chat on it.

In the Claude Compliance API for Claude Enterprise, a 503 on List chats or Get chat messages can mean that the API couldn't read a chat's tags, the key-value labels (such as a cost code) that users set on chats. The right response is to retry the same request with backoff, waiting longer between attempts.

The effect is wider on List chats: a single chat with unreadable tags fails the entire page of results, not just that chat's entry. The tool should therefore hold its position, retry the failed page, and continue to the next one only after the retry succeeds.